Memory is enabled for classic projects in Claude Cowork, the workspaces that group related Cowork tasks. With it, Claude can remember context from tasks a user has run in a project and apply that context to future tasks in the same project. The memory does not pass between projects: what Claude learns in one project doesn't carry over to the others.